**Timeline of a HubSpot staging run in the canva-creator skill**

The canva-creator skill, part of Anthropic's small-business plugin, lays out in its HubSpot Campaign Staging Reference what Claude is to do from first check to publication.

**Before anything is created.** If Claude can't tell whether the user has HubSpot Marketing Hub Professional, it calls `GET /crm/v3/objects/companies?limit=1` and reads the account's `subscriptionType`. A 403 from the social endpoints changes the course of the run: Claude says that staging needs Marketing Hub Professional, that the current plan lacks it, and offers a scheduling CSV.

**Campaign creation.** Claude sends `POST /marketing/v3/campaigns` with `name`, `startDate`, `endDate`, a `currencyCode` drawn from the Business context block, and a `utm` object made of `source`, `medium` and `campaign`. The returned `id`, a UUID, is kept so that posts can be associated with the campaign.

**Post staging.** Every post receives a `scheduledAt` value in ISO 8601 format with a timezone offset. It has to be later than the moment of the API call. Unless the owner asks for another time, Claude chooses noon in the owner's local timezone.

**After the last post.** Claude checks the queue with `GET /marketing/v3/social/posts?status=SCHEDULED&campaignId=<campaign_id>`. It shows date, channel, the caption's first 60 characters and status in a table, and adds the link `https://app.hubspot.com/content/{portalId}/social/campaigns/{campaign_id}`.

**Until send time.** Claude informs the user that the posts are scheduled and will go out automatically, and that any of them can still be edited or cancelled in HubSpot before its send time.